A retail software team sketches three Claude features and wants to know how much freedom it must remove from each to avoid handing users something like general API access.

On Claude Platform, an offering is non-promptable when it reliably limits the instructions, the output, or both. Their three features show each route:

- **Meeting recap for store managers:** the instructions are limited. The team writes them, and people get a summary.
- **Shopping assistant:** the output is limited. Shoppers ask in their own words and get only the retailer's listings.
- **Fraud check:** both are limited. People make a purchase and see "approved" or "declined."

Limiting one side is sufficient, so the shopping assistant can keep its free-text box. The product has to enforce each limit. The classification matters when offering Enterprise Frontier Safeguards (EFS) or, on certain models, zero data retention (ZDR).